**Giving one group different Claude Desktop on 3P settings**

Sometimes one group of users needs settings in Claude Desktop on third-party (3P) that the rest of the organization doesn't share. When administrators manage the configuration from the Enterprise Admin Console on claude.ai, they put those group-specific differences in a permission policy. The fields under **Organization settings** in the **Desktop 3P** section set the configuration keys, and the permission policy holds what varies for that group.